An HR specialist asked Claude to simplify a benefits explainer for three groups of staff. Now he has the original open on one monitor and each new version on the other, comparing them sentence by sentence.

One extra line in the prompt replaces that comparison. Whenever Claude is rewriting, simplifying or adapting material he supplied, he can ask it to list what it changed and what it left out:

```
Alongside the files, list what you changed and what you left out.
```

That list is what he reviews, checking the decisions Claude made instead of holding every output against the original. In Claude Academy's Claude Cowork example with Opus 5.5, the note showed swaps such as "lithosphere" becoming "Earth's outer shell" and named a careers box omitted from all versions.